A marketing operations lead is tired of pasting the same three paragraphs of house rules into every request so that Claude formats reports the way her team likes. She wants those rules written down once.

What she needs is a skill. As Anthropic's data team describes it, a skill is a markdown file containing instructions in natural language, together with files that Claude can reference when needed. Its purpose is to teach Claude how to do a task in line with a team's style and requirements. She would write her rules in plain language in such a file. Anthropic itself uses skills this way for its Slack analytics agent, built on Claude Tag: skill files there encode analytical conventions such as how to structure a written finding and which chart type suits which question.